A support team that needs an answer about a product, a customer's question or an account may want to know where that answer came from and how reliable it is. Pulling findings together from every available source, attributing each one and scoring confidence in the result is the job of customer-research, a skill that Anthropic publishes inside the customer-support plugin. Both the plugin and the skill live in the GitHub repository anthropics/knowledge-work-plugins.